In its comparison table, Anthropic's "Skills explained" guide states when each of five Claude building blocks loads. Skills load dynamically, as needed. Prompts load each turn. Project content is always loaded within the project. Subagents, the specialized assistants that take delegated tasks, load when invoked, and MCP, the Model Context Protocol for connecting to tools and data, is always available.